**Sending a message to a Claude Managed Agents session in PHP, and why the stream comes first**

A Managed Agents session (a beta feature, reached through `$client->beta` in the PHP SDK) communicates through events. The client sends events in, such as a user's message, and reads events out over a Server-Sent Events (SSE) stream.

Input goes through `$client->beta->sessions->events->send()`. Its first argument is the session ID, and the named argument `events:` takes an array of event objects. A user's text travels as an event of type `user.message`, whose `content` holds text blocks:

```php
$client->beta->sessions->events->send(
    $session->id,
    events: [
        [
            'type' => 'user.message',
            'content' => [['type' => 'text', 'text' => 'Review the auth module']],
        ],
    ],
);
```

Output arrives through `$client->beta->sessions->events->streamStream($session->id, ...)`. The returned object is walked with `foreach ($stream as $event)` and released with `$stream->close()` once the loop has finished.

The order of these two calls matters. A session's stream carries only those events that happen after it has been opened, so anything the agent emits between an early `send()` and a late `streamStream()` never appears on that stream. The pattern that avoids the gap is called stream-first: open, then send, then iterate.

```php
$streamingClient = new GuzzleHttp\Client(['stream' => true]);

$stream = $client->beta->sessions->events->streamStream(   // 1. open
    $session->id,
    requestOptions: ['transporter' => $streamingClient],
);
$client->beta->sessions->events->send(                     // 2. send
    $session->id,
    events: [['type' => 'user.message', 'content' => [['type' => 'text', 'text' => 'Review the auth module']]]],
);
foreach ($stream as $event) {                              // 3. read
    echo "{$event->type}\n";
    // handle events and break when the session is done
}
$stream->close();                                          // 4. close
```